Zoe wrote a hook script to handle tool permissions for her team's Claude Code sessions. After her latest edit, a background task sits waiting for approval, and she needs to know whether her script is at fault.

The session's row in agent view (`claude agents`, in research preview) reports this. When a `PermissionRequest` or `PreToolUse` hook returns output that Claude Code can't validate for the call the session is asking about, the row shows the hook event and `hook output invalid:` with the validation error, ahead of the pending request's text. If the hook fails in some other way, the row says the hook failed.

Either way, the session still waits on the same request. Zoe can use the validation error to fix her script, and she answers the pending permission prompt by attaching to the session with `→`.